A junior advisor has just taken over several households from a departing colleague. He requests a summary of one family's private investments, and zero positions come back, although the old meeting notes mention a private equity fund.

The alts-brief skill in Anthropic's Claude for Financial Advisors plugin anticipates this case. It points out that an empty result from an alternatives platform such as iCapital, Addepar or CAIS has two possible causes: the client may hold nothing, or the advisor may lack the entitlement to see that book. The skill tells Claude not to claim either explanation. If the advisor expected positions, Claude is to suggest confirming entitlements. The brief therefore reports that no positions were found and names what was searched, and the junior advisor's next step is to check whether his access covers that family's holdings.